**What should the agent's tools be cut off from on a cloud VM?**

*Honestly I'm newer to infra. My self-hosted Claude Managed Agents (beta) worker runs on a cloud machine, we use Managed Agents through that cloud platform, and the tools run right next to the worker. What am I supposed to block?*

Two things: the worker's cloud credentials and the cloud metadata server. Tool calls should execute in a place with no path to either. On a cloud platform the worker authenticates with the platform's credentials rather than the environment service key, so those credentials are what you're protecting.

The rule holds on every cloud platform that you use Managed Agents through, whether that is Claude Platform on AWS or Claude Models on Google Cloud (Anthropic managed). Check your side-by-side layout against it.